Sharing a parent organization doesn't let several Claude organizations share one credential for tagging claude.ai projects. When code calls the beta project tag endpoints for projects in different linked organizations, it has to pick the key that belongs to the organization holding each project. The credential in question is an Admin API key, and one is required for every Claude organization linked under the parent.